Order matters for a Claude organization that uses legacy zero data retention (Legacy ZDR) and wants a customer-managed encryption key (CMEK) on a workspace. The switch to **Standard data retention** comes first and the attach comes second, since the key can only go on a workspace that retains data. Skipping the switch produces this refusal: "CMEK keys can only be attached to workspaces in this organization that have inference data retention enabled."